Two groups at a museum want their Claude data under a key that the museum keeps in Azure. The digital team builds an audio-guide script writer on Claude Platform, in a workspace already full of older data. The curators work in Claude Enterprise. Both assume that adding a key simply covers everything as it stands.

Customer-managed encryption keys (CMEK) with Azure Key Vault serve both groups, but each has something to settle first.

On Claude Platform, CMEK needs a workspace that retains data. A new workspace is the ideal choice, because existing data stays under Anthropic's key. The digital team's older data would therefore not move to the museum's key, so the team should plan a fresh workspace for the script writer.

On Claude Enterprise, some features turn off or change under CMEK. The curators' administrator should find out which ones before starting.